One message or several? That is the difference to watch when converting a Model Context Protocol (MCP) prompt into Claude API message format with the Anthropic SDK's client-side MCP helpers.

| Argument | SDK | Helper |
| --- | --- | --- |
| Single `message` | Ruby | `Anthropic::Mcp.message(message)` |
| Single `message` | PHP | `BetaMcp::message($message)` |
| Single `message` | Go | `mcp.ToMessage(message)` |
| Single `message` | Python | `mcp_message(message)` |
| `messages` | Java | `BetaMcp.mcpMessages(messages)` |
| `messages` | C# | `BetaMcp.Messages(messages)` |
| `messages` | TypeScript | `mcpMessages(messages)` |

With a single-message helper, call it once for each message in the prompt.